**We have a debrief on a candidate tomorrow. If I use the Greenhouse plugin with Claude, can it pull the feedback together, and does it make the call for me?**

It can pull the feedback together, but the decision stays with you. The `candidate-debrief` skill in the Greenhouse plugin compiles an evidence brief for one candidate from Greenhouse scorecards. A request like "prep the debrief for Priya" is the kind of prompt it is meant for. Afterwards, you state the decision, and the skill records it in Greenhouse as a note or a stage move. It makes that record only after you confirm.